**EFS eligible: when the control doesn't appear**

**EFS eligible** is a Claude Console control for platforms that offer Enterprise Frontier Safeguards (EFS) to their customers. When it is missing, verify two conditions: that you hold the Organization Admin role, and that your organization has accepted the EFS terms. If both already hold and the control still isn't there, the next step is to ask your Anthropic account team.